A monday.com customer who wants to run Claude in the platform has four routes, as claude.com described them in August 2026. A team can build its own agent from prompts with monday Agents, bring in Claude Managed Agents through Bring Your Own Agent (BYOA), pick Pre-built Agents from the monday Agents Store, or plan and assign agent tasks from the monday dashboard with the Claude Coding integration.